Getting a session with an MCP (Model Context Protocol) server takes two calls in Go: one creates a client that carries the application's name and version, and the other connects that client over a transport. Neither call belongs to Anthropic's Go SDK for the Claude API, whose own `mcp` package converts tools for the beta tool runner. Both come from `github.com/modelcontextprotocol/go-sdk/mcp`, aliased `mcpsdk`, and they are `mcpsdk.NewClient` and the client's `Connect` method.

```go
mcpClient := mcpsdk.NewClient(&mcpsdk.Implementation{Name: "my-app", Version: "1.0.0"}, nil)
session, err := mcpClient.Connect(ctx, &mcpsdk.CommandTransport{Command: exec.Command("mcp-server")}, nil)
```